A high school computing teacher sees her bot disconnected and starts hunting through her laptop's settings. A quick request to the shared event server gets no answer at all.

For Agent Battle, the Claude Managed Agents workshop in anthropics/cwc-workshops, the `/cwc-fix` command treats this as outside her machine. The test is whether the event server's config endpoint responds:

```bash
curl $EVENT_URL/api/config
```

If that fails, the event server is unreachable, and the command calls it the facilitator's problem. The facilitator restarts the server from their hosting dashboard, and there is nothing to fix on the participant's computer. Claude is told to have the participant flag the facilitator. Her bot reconnects automatically once the event server is back.